Sometimes a chat or task in Claude reaches a step that the person wants to do themselves, such as a website sign-in. The person can take over the browser, finish that step, and return control to Claude, keeping in mind that their entries are visible to Claude. What they take over is hosted on Anthropic's servers and is called the cloud browser, a beta feature gradually reaching Pro, Max, and Ultra plans.